To get GitHub's OIDC identity token onto disk so that Workload Identity Federation can exchange it for Claude API access, a GitHub Actions job granted `id-token: write` can run this shell command:

```bash
curl -sS -H "Authorization: Bearer $ACTIONS_ID_TOKEN_REQUEST_TOKEN" \
  "$ACTIONS_ID_TOKEN_REQUEST_URL&audience=https://api.anthropic.com" \
  | jq -r .value > /tmp/gha-jwt
```

Here `jq` extracts the JSON Web Token from the response's `value` field, and the `audience` query parameter is set to `https://api.anthropic.com`. The runner supplies both the endpoint, in `ACTIONS_ID_TOKEN_REQUEST_URL`, and the bearer credential, in `ACTIONS_ID_TOKEN_REQUEST_TOKEN`.